`IMeetingH323Helper` integrates H.323/SIP room systems with the Zoom Meeting SDK and is obtained by calling `GetH323Helper()`. `IMeetingPhoneHelper`, obtained with `GetMeetingPhoneHelper()`, handles PSTN (telephone network) dial-in and dial-out. `IMeetingLiveStreamController`, obtained with `GetMeetingLiveStreamController()`, streams to YouTube, Facebook or a custom RTMP destination. The Zoom plugin's singleton hierarchy guide lists each of the three as a Windows-only object under the meeting service.